**When bash says "command not found" or "Permission denied"**

A command that Claude requests through the Claude API's bash tool may name a program that isn't there, or touch a file it lacks permission for. Bash then prints a line such as `bash: /root/sensitive-file: Permission denied`, and the application passes that text back to Claude. The missing-command case is returned like this:

```json
{
  "type": "tool_result",
  "tool_use_id": "toolu_01A09q90qw90lq917835lq9",
  "content": "bash: nonexistentcommand: command not found",
  "is_error": true
}
```

In either case, the shell's message fills the `tool_result` content and the failure is flagged with `is_error`.